A recommendation about which design pattern to reuse rests on data when it comes with engagement and conversion figures for every surface compared. In a pattern consistency audit run in Claude Cowork, Claude can fetch those figures itself if the user connects Amplitude. Unlike the Figma and GitHub connectors listed in the same setup, the Amplitude connector is marked optional.